At two in the morning, an on-call operator at a regional bookseller learns from a customer email that the online store is down. Releases are copied to the server by hand, no alert fired, and rebuilding the machine means recalling settings from memory. Afterward he wants to name the underlying weakness in his write-up.

The `tech-debt` skill in Anthropic's Engineering plugin, part of the GitHub repository anthropics/knowledge-work-plugins, calls it infrastructure debt. The skill's examples are manual deploys, no monitoring and no IaC, short for infrastructure as code, the practice of defining servers and their settings in files. The risk it gives for this category is incidents and slow recovery.

His night contained all of it. The hand-copied releases, the missing alerts and the unrecorded server settings match the three examples, and the outage with its long rebuild matches the risk.